**What Claude needs before it controls a simulated device**

Before Claude first controls a simulated iPhone or iPad, the desktop app asks you to allow that device, and agreeing lets Claude both control it and capture screenshots of it. Don't count on the request in a session set to Bypass permissions mode, where it might be skipped. Removing Claude's simulator tools is a separate step, done by switching off simulator access in the app's settings. This consent step belongs to the iOS Simulator pane in Claude Code Desktop, in public beta on macOS.